A veterinary clinic's part-time developer, Tomasz, wants to set up a new assistant, see which ones already exist, look at one of them closely and change it later.

In the beta Bedrock API, documented in the Claude Platform docs, that assistant is an agent, and four endpoints cover his list:

```
POST /anthropic/v1/agents              Create Agent
GET  /anthropic/v1/agents              List Agents
GET  /anthropic/v1/agents/{agent_id}   Get Agent
POST /anthropic/v1/agents/{agent_id}   Update Agent
```

Tomasz needs only two paths. On the collection path, `POST` creates an agent and `GET` lists agents. On the path that ends in `{agent_id}`, which he replaces with one agent's ID, `GET` fetches that agent. An update also uses `POST`, sent to that same single-agent path.